**My understanding is that the claude-quickstarts Linear bridge for Claude Managed Agents is tied to whichever workspace installs it first. Correct? And how would I let a second workspace in?**

Correct. In the claude-quickstarts version of the Linear × Claude Managed Agents example, the first Linear workspace to install the agent owns the bridge. An install from any other workspace is refused unless you list that workspace in this setting:

```
LINEAR_ALLOWED_ORG_IDS
```

Adding your second workspace to that list is how you let it install the agent. This is stricter than the old version in claude-cookbooks, which let any workspace that could reach the server install the agent.